**Q: We have a demo in an hour and the MCP tunnel proxy says `IP validation failed`. The quickest route is disabling the check until afterward, yes?**

Keep IP validation on. The fix for a Claude Enterprise MCP tunnel starts with finding out what the MCP server's hostname resolves to, either on the proxy's host or, for Helm, from a pod in the cluster:

```bash
dig +short docs-mcp.example.corp
```

If the resulting address is legitimate, allow another address range, then apply the change. If the address isn't legitimate, don't allow it. For research preview tunnels, this guidance covers release 3.0.0 or later only.